**A worked example of custom spinner tips in Claude Code**

*Question:* Someone shared this for my Claude Code user settings. What will I see?

```json
{
  "spinnerTipsOverride": {
    "label": "Acme tip",
    "tips": [
      "Run /review before opening a PR",
      {
        "id": "gateway-errors",
        "text": "Seeing 5xx errors? Check the gateway status page first",
        "cooldownSessions": 5,
        "priority": 2
      }
    ]
  }
}
```

*Answer:* Both tips join the spinner rotation prefixed `Acme tip:` instead of `Tip:`. The plain string has the defaults, so it may return in the very next session. Once `gateway-errors` has been shown, it stays hidden until five sessions later, and its `id` preserves that cooldown if you reorder. When it has gone unshown as long as a priority-`0` tip, it appears first. The label and tip object need v2.1.247 or later.